**A `screenshot` call from Claude arrived with `"input": {}`. Did the arguments get dropped somewhere?**

Nothing was lost. In Claude's computer use toolset (`computer_toolset_20260801`), each action is its own member tool, named in the `tool_use` block's `name`, and the action's arguments travel in that block's `input`. A `screenshot` call with an empty object is normal. Compare the `name` and `input` fields of three calls from Messages API responses:

```json
[
  { "name": "left_click", "input": { "coordinate": [512, 742] } },
  { "name": "type", "input": { "text": "pictures of cats" } },
  { "name": "screenshot", "input": {} }
]
```

Your handler reads `coordinate` for the click and `text` for the typing. For the empty `screenshot` call, it captures the screen and returns the image. The full blocks also include `type`, `id` and `"toolset_name": "computer"`.